The Sonos plugin for Claude plays audio on a user's Sonos system from more than one kind of source. Its Claude marketplace listing says it can play music and radio from the user's connected music services. It can also play the user's Sonos favorites and Sonos playlists. The listing's own wording is: "Play music and radio from your connected music services, or your Sonos favorites and Sonos playlists."